Zipping two lists together seemed natural to the developer of a vinyl record shop's catalogue: albums in one vector, Claude's write-ups in the other, paired by position. Then a jazz record appeared with a paragraph about punk guitars.

The write-ups came from the Message Batches API, and its results arrive in any order. Position says nothing about which request a result answers. The Anthropic Rust SDK carries the link in `custom_id`, an identifier that the caller chooses. The shop sets it to the album's catalogue code when building each request:

```rust
BatchCreateRequest::builder().custom_id(id).params(params).build()
```

The same value comes back on each result line:

```rust
let mut results = batches.results(&batch.id).await?;
while let Some(line) = results.try_next().await? {
    let id = line.custom_id;
    // look up the album by id
}
```

The developer saves each write-up under `id` and deletes the zip.